**Q: There's a Microsoft 365 folder in Anthropic's financial-services repo. It isn't one of the finance plugins, is it? And what's in `scripts/`?**

Correct, it isn't. `claude-for-msft-365-install/` in anthropics/financial-services is admin tooling for the Microsoft 365 add-in, and it is separate from the FSI (financial-services) plugins. It sits at the top level of the repository rather than under `plugins/`.

The `scripts/` directory is also at the top level, and it includes `deploy-managed-agent.sh`, `check.py`, `validate.py`, `orchestrate.py` and `sync-agent-skills.py`. Two of these come up in the repository's CLAUDE.md instructions for contributors: `check.py` is run before committing, and `sync-agent-skills.py` is run after editing skills.